Kenji, a data engineer at a publisher, is writing a loader that copies his organization's Claude activity, usage and cost figures into a warehouse. He expected to write a different handler for every data set.

The analytics resources in the Anthropic Python SDK (beta) share one calling pattern. Every resource under `client.beta.organization.analytics` exposes only `list(**params)`, and each call is a GET request under /v1/organizations/analytics/. There are fourteen: `summaries`, `users`, `apps.chat.projects`, `projects`, `connectors`, `plugins`, `skills`, `artifacts`, `usage`, `cost`, `usage_report`, `user_usage_report`, `cost_report` and `user_cost_report`.

```python
analytics = client.beta.organization.analytics
skills = analytics.skills.list(**params)
cost = analytics.cost.list(**params)
```

In this code `client` is the SDK client and `params` holds the request parameters. None of the fourteen has a `retrieve`, `create`, `update` or `delete` method, so Kenji's loader only ever reads lists.